What did the connector actually hand back? A city transit agency's debugging panel shows a path and a couple of lines for one cloud Claude tool call, and the developer suspects that her code dropped the rest.

When a connector result is saved to a file, as happens in some organizations, the `tool_result` block in a Compliance API remote session transcript (Claude Enterprise only) holds the file's path and a short preview. The saved text follows at the end of the block, in one or more `text` entries that each begin with the line `[Text from file <path>]`. Her panel should collect all such entries rather than the first alone.

Two limits apply. The entries can be absent, for example when the result was too long to show in the conversation. Saved text also has no hash to check against, so the panel cannot mark it as verified.